**What must I add to a request to get adaptive thinking on Claude Opus 5.6?**

*Starting fresh on Opus 5.6 and I want thinking active. What's the required parameter?*

Nothing is required. On Claude Opus 5+ and Sonnet 5+, adaptive thinking is the default, so a Claude API request gets it in either of two ways: pass `thinking: {type: "adaptive"}`, or leave `thinking` out entirely. This Anthropic Python SDK call already runs with adaptive thinking:

```python
with client.messages.stream(
    model="claude-opus-5-6",
    max_tokens=64000,
    messages=[{"role": "user", "content": "Plan a database migration"}]
) as stream:
    for text in stream.text_stream:
        print(text, end="", flush=True)
```

Adding `thinking={"type": "adaptive"}` states the same thing explicitly. Seeing the thinking is a separate matter: on these models `display` defaults to omitted, which leaves the thinking text empty until you set `"display": "summarized"`.